# Interrupted CA replacements and what they mean for revocation

Replacing the certificate authority (CA) of a Claude Enterprise MCP tunnel doesn't always end cleanly. Before an Owner revokes any CA, operators build a list of CA fingerprints in use, and an interrupted replacement changes what that list must contain. The CA fingerprint printed for an install may not be the CA behind the server certificate that its proxy serves.

Consider first a replacement that failed or isn't finished, or a CA that was lost. A proxy may still be serving the old server certificate, and that includes a proxy on an added Docker Compose host. The old fingerprint then comes from your records and joins the list. It also joins when an install that has ever connected prints nothing, or prints a value that an Owner doesn't find under **Certificates**. An operator who has no such record revokes nothing and contacts the Anthropic account team.

A rollback creates the opposite risk. After a return to the old CA, a proxy on any host might still serve a certificate from the new one. Either add the new CA's fingerprint to the list, or first finish going back to the old CA on each host.

A complete list isn't sufficient. Revocation waits until no replacement is under way, although a replacement that halted at the limit of two CAs is not treated as under way. Each install must also pass a tool call test on the CA that will remain. Installs with a revoked or expired CA, and installs serving no requests, are excused from the test, yet their CAs remain listed.

For a research preview tunnel, these rules apply only on release 3.0.0 or later.